A developer comparing prompts may spot "age or weight" in one and "age and weight" in another, in the line about sharing what a children's medicine label states. Neither needs correcting. "Or" is the wording for Claude Haiku 5.5, Claude Sonnet 4.6 and Claude Haiku 4.5. "And" belongs to Claude Sonnet 5.6 and to Claude Fable 5.1 and 5, Claude Opus 5.5, 5, 4.8, 4.7 and 4.6, and Claude Sonnet 5.5 and 5. All of them cover the dose and any ask-a-doctor instruction. Each text is a medication dosing block, a `<medical_guidance>` system prompt section to be copied exactly for its model.